**Our firm uses a research provider. Where does its material land in the Claude for Financial Advisors meeting prep, and does it get reworded?**

When the research platform is read (the pre-meeting template calls it source 9), its material goes in the Talking Points & Anticipated Questions section, in a block headed "Research platform — [provider] — For discussion". That block leads the section, with only the underperformance point above it. It has one entry per topic searched, and the entries appear exactly as returned, in the order the topics were searched, so they are not reworded. The research read's Sources lines are placed elsewhere: they go under the "Sources and as-of" line of the Data Note, near the top of the document.